**Q: Outside HR, which Jamf teams got the furthest with Claude? Numbers, please.**

A: Anthropic's case study of Jamf's Claude Enterprise rollout highlights two. In Marketing, 62.5% of submitted use cases were in production, one of the highest conversion rates in the company. The live use cases included competitive intelligence, SEO optimization, personalized social content at scale and AI-powered live chat. The second is Enterprise Transformation, a 15-person team of strategic program managers whose job is to drive organizational change. On that team, people creating reusable Claude Skills made up 60% of licensed users.